For a pilot of a property-maintenance agent, the product lead sets two requirements: repair notes should refresh somewhat faster than every 15 seconds, and nothing may be erased yet, though the team wants to see what would have been. The agent uses Claude Managed Agents (beta) with a self-hosted environment, and the notes are a memory store synced by `EnvironmentWorker`. A 10 s interval plus `"log_only"` deletions covers both requirements.

Python:

```python
EnvironmentWorker(client, environment_id=..., environment_key=..., workdir="/workspace",
                  memory_sync_interval=10, memory_sync_deletions="log_only")
```

TypeScript:

```typescript
new EnvironmentWorker({ client, environmentId, environmentKey, workdir: "/workspace",
  memorySyncIntervalMs: 10_000, memorySyncDeletions: "log_only" })
```

Go, as fields of `environments.EnvironmentWorkerOptions`:

```go
MemorySyncInterval:  10 * time.Second,
MemorySyncDeletions: environments.MemorySyncDeletionsLogOnly,
```

Ten seconds is above the 5 s minimum and costs more memory-store requests than the default. Log-only mode performs the usual deletion checks and logs would-be deletes, while uploads and downloads continue as normal.